# Reading a Plugin's content scan

In the Claude Plugins API, available only to Claude Enterprise organizations without HIPAA readiness enabled, the Plugin object returned by Create Plugin (`POST /v1/organizations/plugins`) carries a `content_scan` field. It describes the scan of the served version and is null when that version has not been scanned.

The scan's `status` governs how its other fields are read. The verdict, `assessment`, is set only when `status` is `completed`, and it takes one of four values: `pass`, `warn`, `fail`, or `unknown`. A `warn` is not always a milder finding, since it can mean a `fail` that was allowed in claude.ai.

The `reason` field has two meanings. On a `warn` or `fail`, it names the primary mechanism that the scan found or suspects, such as `credential_exposure`, `guardrail_tampering`, `hidden_code_execution`, or `unanalyzable_binary`. It is null on a `pass`, while a scan runs, and when no mechanism is reported for the verdict.

On an `errored` scan, `reason` is not a finding. It explains why no verdict exists:

- `scan_invalid_archive`: the scan refused or could not process the archive. Running it again will not help, so change the files and store a new version.
- `scan_did_not_finish`: the scan did not finish or its result is no longer available. Retry it in claude.ai if a retry is offered.
- `scan_unavailable`: the scan could not run or its result cannot be read right now. Read the version again later, then retry in claude.ai if offered.
- null: a compliance configuration ruled out the scan.

If those steps do not help, contact support. Spelling depends on the request: one that sends the optional `anthropic-beta: ce-plugins-2026-09-01` header receives each value with hyphens, such as `credential-exposure`.